**`tool_result` images and tool-result clearing**

A `tool_result` is the preferred place on the Claude API for an image that a tool generated or fetched. Server-side context editing can clear old tool results, and the client's history stays unedited while that happens. No server-side mechanism prunes an image located in a plain user turn. The distinction matters on models with preserved thinking, such as Claude Fable 5.1, where a client-side removal changes earlier messages and invalidates the `thinking` blocks that came after.